A platform engineer's company keeps its monitoring in Google Cloud. He administers the Claude apps gateway and wants its telemetry to arrive there directly, using the credentials that the gateway already has.

Claude Code 2.1.284 added an authentication option for this. The gateway's `telemetry.forward_to` setting lists the destinations to which telemetry is sent, and those destinations can now carry:

```
auth: { google: {} }
```

With this option, telemetry can be exported straight to Google Cloud's OTLP endpoint (OTLP is the OpenTelemetry protocol). The export uses the gateway's Google Cloud credentials. He points a `telemetry.forward_to` destination at Google Cloud's OTLP endpoint and adds `auth: { google: {} }` to that destination, and the gateway signs in with its own Google Cloud credentials.